**Sending many Message creation requests together**

A developer who wants to submit a group of Message creation requests to the Claude API as a single batch uses the beta Message Batches API. The group that results is called a Message Batch. Creating one takes an HTTP POST to the batches collection path, which is the operation named "Create a Message Batch":

```
POST /v1/messages/batches
```